Identifying details on one side and market figures on the other: this is how the S&P Global tear-sheet skill lays out the top of an equity research page. Ticker (exchange), sector / industry and headquarters sit on the left, while stock price, 52-week range, market cap, enterprise value (EV), shares outstanding and beta sit on the right. The skill renders these key-value pairs compactly in a borderless table of two columns, which forms the Company Header of the Equity Research Tear Sheet.